**CSAT target for a Claude-routed support desk? And where does the data come from?**

Aim for 90 percent or higher; top performers often reach at least 95 percent. CSAT stands for customer satisfaction, and the score reflects how happy customers are overall with the support process. The data often comes from post-interaction surveys sent to customers after they deal with support. Routing belongs in this picture because effective routing contributes to higher satisfaction. It is a contributor, though, and the score covers the whole support process. CSAT is one of the general support metrics that are useful whether or not an LLM like Claude handles the routing.